Preparing a post-incident review, a QA lead at a mobile app company reads a two-week-old paging decision and needs to get from that short summary back to the original alarm and the conversation around it.

Entries in the paging log of Anthropic's On-Call Kit (anthropics/oncall-kit, a reference implementation that is not maintained) end with a field for this purpose. The log, `paging-log.md`, receives an entry from Claude on every page or no-page decision, and the last of each entry's five fields is Links:

```
- Links: {{alert, thread, incident record}}
```

It points to three things: the alert, the thread and the incident record. The other four fields (Values, Clause, Ambiguity and Ladder) describe the decision itself, while Links leads out of the log. She follows it to see the alert that fired, read the thread and open the incident record for her review.